Reviewing his books, a plumber sees that a supplier charge seems to have been entered twice, two days apart. He asks Claude to delete the extra one for him.

Under the approval gates of the month-end-prep skill in Anthropic's Small Business plugin, Claude is told never to void or modify a ledger transaction directly. Its job is to surface flags, and the owner makes the changes in the ledger. The pair is presented as a suspicious duplicate, the plumber decides whether it is legitimate or a real duplicate, and he voids it himself in his bookkeeping software.

Another gate applies earlier. The skill tells Claude never to run reconciliation on a month that has been filed, so Claude confirms the books are still open before pulling any data.